Verify first, then forward: that is the order for a link produced by a custom tool in a Claude Managed Agents session with async tools (beta, header `managed-agents-2026-04-01`). Say a lookup tool returns the address of a release page, and the agent has to read that page with web fetch. Appearing in the tool's result might not qualify the address as a URL that appeared in the session. The developer inspects it, makes sure it is an expected URL, and only then passes it to the session in a `user.message`.